A stochastic generation step, in the context of hill-climbing a Claude-powered app (running a fixed eval, editing, and running it again), sits between the lever being tuned and the score. The prompt under edit builds an artifact, such as a memory store, a retrieval index or a synthesized corpus, and the eval then grades reads made against that artifact. Because the step is random, the same prompt can yield different artifacts on different runs. Flows of this shape need that run-to-run spread, called build variance, measured before round 1 begins.